**Q: I manage an operations team and keep hearing about custom skills for Claude. In what situations is it worth building one?**

A custom skill is a package your organization writes to teach Claude its own workflows and domain knowledge. It fits four kinds of goals:

- **Codifying team knowledge.** Your team has specific methodologies, and you want them captured so Claude can follow them.
- **Consistency.** You want the same standards applied across all interactions.
- **Workflow automation.** A job consists of several steps that need to be chained together.
- **Intellectual property.** You want proprietary methods kept secure.

If your goal matches one of these, a custom skill is the feature to use. Anthropic's pre-built skills, such as Excel, PowerPoint and PDF, do not carry your organization's own methods.